Compatibility can point to different classes in an example intent scheme for Claude-based support ticket routing. A third-party compatibility inquiry goes with API usage questions and integration assistance into integration and API. A compatibility issue is grouped with software bugs, hardware problems and performance problems as a technical issue. Customers who want to learn, and who ask for webinar or workshop information, product training or documentation, fall under training and education.